**Q: I'm new to this and I tend to write long prompts. When I give QuickDesign a product photo, how much should I also spell out about colours and materials?**

Leave out whatever the photo already shows. One item on the QuickDesign skill's pre-generation checklist asks, "Is the prose describing things the references already show?" If it is, Claude is told to cut that text and let the reference images do the work. The skill's multi-reference guide counts describing a product in prose while also passing it as `@Image2` (the label for the second attached reference) as a common mistake, because it says verbose prose dilutes the reference signal. It advises keeping the prose for action and setting. A phrase like "beige sneaker with suede toe and ripstop body" can go once the sneaker photo is attached.